`user.tool_result` belongs to a group of three Claude Managed Agents event types with no queued phase; the other two are `user.custom_tool_result` and `user.define_outcome`. The server processes each of them on receipt. When such an event is echoed back on the session stream, its `processed_at` field (the ISO 8601 time at which processing finished) is already filled in. That differs from `user.message` and `user.interrupt`, whose `processed_at` is `null` while they wait behind earlier events.